Searching the `ant` CLI's commands for a way to freeze an agent, a developer at a ferry-booking company finds none, and the SDK offers nothing either. Her timetable-sync agent on a self-hosted Claude Managed Agents server is overwriting good sailing times with bad ones.

The absence is real: neither the SDK nor the `ant` CLI has a method for pausing an agent. Two other routes exist.

The first is a plain HTTP request, `POST $ANTHROPIC_BASE_URL/v1/agents/{agent_id}/pause`, sent with a tool such as `curl`.

The second is the console on the server, usable when that console shows risk detection and the agent isn't archived or already paused. She opens the agent under **Agents**, checks its ID in the URL, clicks **Pause agent** and confirms.

Either way, the pause ends the agent's session sandboxes, and unpausing doesn't restore them to their earlier state.